Luis is building an internal admin screen for a retail chain. One dropdown sets how an add-on is offered to staff, and another sets who the choice applies to. He needs the exact options for both.

Two types in the Claude API's organization Plugins resource define them. `PluginInstallationPreference` takes one of four values:

```
"auto_install"
"available"
"not_available"
"required"
```

`PluginInstallationTarget` has two forms:

```
PluginInstallationTarget = PluginTargetOrganization or PluginTargetRBACGroup
```

His first dropdown therefore has four entries and his second has two kinds of target: the whole organization or one RBAC Group. An individual member is not among the installation targets. This matches Set Plugin Installation Setting (`POST /v1/organizations/plugins/{plugin_id}/installation_settings/{target}`), which sets or changes an organization-owned Plugin's installation setting for the whole organization or for one RBAC Group.